**Q: If the Core Primitives working group agrees on a change, does it go straight into the MCP spec?**

Agreement in the group is only the first step. For the Model Context Protocol (MCP) Core Primitives Working Group, the path depends on the kind of decision:

- **Additive spec changes** need WG consensus, followed by Core Maintainer approval.
- **Breaking or fundamental spec changes** need WG consensus, then Core Maintainer approval plus wider review.
- **Scope expansion**, meaning the group taking on more than its current scope, requires Core Maintainer approval.

Even a purely additive change therefore needs the Core Maintainers to sign off. Consensus alone is sufficient for technical design within the group's scope.